The owner of a door and window company receives plans for an office fit-out. One sheet tabulates the doors, no table lists the windows, and a few items carry short notes saying someone else will handle them.

The proposal-builder skill in Anthropic's Small Business plugin tells Claude to take quantities from a drawing's schedules and legends, the tables and keys printed on the sheets, and not by measuring the drawing. The door count comes from the door schedule. Where a schedule is absent and quantities must be counted, as with these windows, Claude says so and states the count as an assumption.

Anything marked "by others" or "NIC" is a scope boundary. The skill has Claude copy those notes verbatim into the part of the proposal that lists what is not included.